Most of Hyun-woo's day is spent in Claude Code, building a bookstore chain's stock-lookup agent on Claude Managed Agents. When risk detection flags that agent, he starts typing his own summary of the problem to paste in.

He can skip the summary. The findings come with a prompt under **Fix with Claude Code**. Clicking **Show full prompt** lets him read all of it first, and **Open in** sends it to Claude Code. If he prefers to make the change by hand, **Open agent** lets him edit the agent himself.

Whichever route he takes, existing sessions keep the tools they started with. He still has to interrupt running sessions and then update each session's tools or archive it. An archive can't be undone, and an archived session can lose its files.